A developer building an invoice-reading tool for an accounting firm installs the Python package with `pip install -U "anthropic[aws]"`. She writes `AnthropicAWS()` and wonders what else the client needs to know about where her requests should go.

Claude Platform on AWS is Anthropic-operated access to the Claude Developer Platform through AWS infrastructure. Its client requires two values: the AWS region and the workspace ID. Each can come from a constructor argument or from the environment, as `AWS_REGION` and `ANTHROPIC_AWS_WORKSPACE_ID`. The client has no default fallback for either one, so she must supply both.

She exports the two variables in her deployment environment, and the Python code then needs no arguments:

```python
from anthropic import AnthropicAWS

client = AnthropicAWS()  # reads AWS_REGION and ANTHROPIC_AWS_WORKSPACE_ID
client.messages.create(
    model="claude-opus-5-6",
    max_tokens=1024,
    messages=[{"role": "user", "content": "List the fields usually found on an invoice."}],
)
```